**What exactly is the PrivCo Data plugin I see in the Claude marketplace?**

PrivCo Data is a plugin in the Claude marketplace that gives Claude PrivCo private-company intelligence. It bundles two things. The first is a set of 17 MCP tools, meaning tools that Claude calls through an MCP server, which search companies, people, funding and deals and return profiles, financials and contacts. The second is a skill, a set of instructions that teaches Claude the filter semantics of those tools and the workflows for using them. The listing describes the package as "PrivCo private-company intelligence" and offers an "Add to Claude" button.